Exporting a Claude Enterprise organization's chats by update time from the command line takes three query parameters and two headers in the following Compliance API request. The parameters set the sort (`order_by=updated_at`), the earliest update time to include and a limit of 100; no users are named, so the scope is organization-wide.

```bash
curl --fail-with-body -sS -G \
  "https://api.anthropic.com/v1/compliance/apps/chats" \
  --data-urlencode "limit=100" \
  --data-urlencode "order_by=updated_at" \
  --data-urlencode "updated_at.gte=2025-06-01T00:00:00Z" \
  -H "anthropic-version: 2026-10-21" \
  -H "x-api-key: $ANTHROPIC_COMPLIANCE_ACCESS_KEY"
```

One header states the version, `anthropic-version: 2026-10-21`. The other supplies the Compliance Access Key under the name `x-api-key`.